**Q: Want to send different request types to different Claude prompts. Where do I start?**

Start by defining your categories. What you're describing is a routing workflow, in which requests are categorized and then passed to specialized handling, and its first step is listing the types of content or requests your application needs to handle. A tool that generates video scripts with Claude, for instance, might define genres such as Educational, Comedy and Reviews.

Once the list exists, give each category its own specialized prompt template. Later, Claude classifies each incoming request into one of your predefined categories, and your application uses that result to pick the matching template.